**Returning a function's output to Claude**

After your code has run a function that Claude requested through the Claude API, the output must go back labeled with the call it belongs to. Copy the id from Claude's request, the `tool_use` block, into `tool_use_id`, and put the output in `content`. The message that delivers it has the role `user`, and the block's type is `tool_result`. Below, in TypeScript, `runTool` stands for your own function that runs a tool by name:

```typescript
const toolResults = response.content
  .filter((block) => block.type === "tool_use")
  .map((block) => ({
    type: "tool_result",
    tool_use_id: block.id,
    content: runTool(block.name, block.input),
  }));

messages.push({ role: "user", content: toolResults });
```